**Q: `thinking-binding-controls-2026-08-01`: what do I get for sending it?**

Two things, as described on September 1, 2026, both concerning thinking blocks that you replay to the Claude API in a conversation's history.

The first is visibility. This beta header adds an `input_transformations` response field that reports blocks the API dropped, such as a Claude Fable 5.1 or Claude Mythos 5.1 block replayed to an earlier model.

The second is a choice. On Claude Fable 5.1, the API checks that nothing ahead of a thinking block (`system`, `tools`, or an earlier message) has changed. Setting `prefix_mismatch_behavior` decides what happens to a block that fails that check: it is either rejected or dropped.